**Q: I usually start Claude Code with a couple of command-line flags, and when I come back to a session later I forget which ones I used. Does it remind me anywhere?**

A: Look at the hint printed when you exit, the one that begins "Resume this session with". Claude Code 2.1.317 improved that hint so that it repeats the flags you launched with, placed ahead of `--resume`. The changelog's example is `--chrome --debug`: if you started the session with those two flags, the exit hint shows them before `--resume`.